**Attributing Claude Code requests to a workflow**

If a Claude Code beta trace shows `custom` where you expected the name of a workflow you wrote, the name was replaced because `OTEL_LOG_TOOL_DETAILS` is not set; that variable gates `workflow.name` on the `claude_code.llm_request` span. The particular run can still be identified. Agents spawned by a Workflow tool run carry an identifier prefixed `wf_`, while other agents carry none, and it lives in `workflow.run_id`.